**A 400 error from the `tools` override on Amazon Bedrock**

If creating a Claude Managed Agents session on Amazon Bedrock (a beta API) returns a 400 error after you supplied a replacement tool list, look at the `configs` entries in it. That list is the `tools` field of the `agent_with_overrides` object passed as `agent`. Amazon Bedrock lacks support for two tools, and naming either of them in a `configs` entry is enough to fail the request. The two are `web_search` and `web_fetch`.